**Q: We're reviewing a subscription cancellation flow and an influencer campaign in the same week. What does the product-legal currency watch in claude-for-legal flag for those?**

Both come up in the file's group on FTC §5 and dark patterns. For the cancellation flow, the relevant entry covers dark patterns and negative options: it names the FTC "click to cancel" rule and says to verify its current status, without stating that status itself. For the campaign, the file notes that the endorsement guides were updated in 2023 and lists influencer disclosure, fake reviews and testimonials as the topics involved. The currency watch, `references/currency-watch.md` in Anthropic's product-legal plugin, was last verified on 2026-05-10.